The Claude Code HIPAA settings example README, in the anthropics/claude-code repository, warns that its files don't cover anything an organization later allows. A sandboxed command can send data to any allowlisted host, and that includes other repositories on the same Git host. An approved plugin, MCP server, or hook runs outside the sandbox altogether.